**Found a blog post from around New Year 2025 calling Anthropic's Java and Go clients "alpha." Was that accurate, and what happened next?**

The post was right for its moment. Anthropic released official Java and Go SDKs for the Claude API on December 17, 2024, both in alpha. They then matured on separate schedules. The Java SDK moved from alpha to beta on January 31, 2025, and reached its first stable release on March 31, 2025. The Go SDK went from alpha to beta on March 31, 2025, and its first stable release came on May 22, 2025. The repositories are `anthropics/anthropic-sdk-java` and `anthropics/anthropic-sdk-go` on GitHub.